Writing a help tooltip for a catering company's operations console, a developer needs to tell on-duty staff what to do when a call to Claude Platform's Compliance API comes back as 400 Bad Request. Her first draft reads "Malformed request, try again".

Both halves are off. A 400 here means that the request was syntactically valid, but the server rejected a parameter or a header, or the Compliance API is not enabled for the organization. The normal response is to correct the cause named in the message and only then resend.

Her console should also read `error.details.error_code`, because two values change the advice:

- `transcript_page_read_limit_exceeded`: a page of a session's transcript is too large to read, and the same request must not be resent.
- `api_key_not_restricted_to_organization`: a new key has to be created before resending.